`claude_file_uploaded` and `claude_chat_created` are the activity types for file uploads and chat creations in the Activity Feed of Anthropic's Compliance API. Listing each under its own `activity_types[]` parameter returns both kinds, and `created_at.gte` limits them to April 1, 2026 onward.

```bash
curl --fail-with-body -sS -G \
  "https://api.anthropic.com/v1/compliance/activities" \
  --data-urlencode "activity_types[]=claude_file_uploaded" \
  --data-urlencode "activity_types[]=claude_chat_created" \
  --data-urlencode "created_at.gte=2026-04-01T00:00:00Z" \
  -H "x-api-key: $ANTHROPIC_COMPLIANCE_ACCESS_KEY" \
  -H "anthropic-version: 2026-10-21"
```